Priya handles IT for a 40-person architecture firm on a Claude Team plan. A colleague mentions that Anthropic has merged two ways of working with Claude into one, and Priya wants to know whether her firm can try it and whether it is a finished release.

Her colleague is describing unified Claude, a single place for chat and Cowork. Anthropic announced on October 8, 2026 that unified Claude was available in public beta, so it was not a general release at that date. The announcement covered organizations on Team and Enterprise plans, which includes Priya's firm.

Joining the beta is an admin's choice. Unified Claude is off by default, and the organization has to opt in. An Owner or Primary Owner does this in Organization settings > Capabilities by turning on "Chat and Cowork unified (beta)".